`Xvnc`, TigerVNC's server, is one way to supply the desktop for Anthropic's Computer Toolset Quickstart. It is a single process that needs nothing else, and it installs with `apt install tigervnc-standalone-server`. The quickstart requires a VNC server without a password on a screen no larger than 1920×1200. `Xvnc` asks for a password by default, and `-SecurityTypes None` turns that off. With no password, the server should stay on localhost, hence `-localhost`:

```bash
Xvnc :1 -geometry 1280x800 -depth 24 -SecurityTypes None -localhost -rfbport 5900 &
```